A budget officer learns that her agency's developers want to call an AI model from within the cloud they already use. She has three questions: who sends the invoice, how charges add up, and whom to ask about commitments.

Claude is available as a managed service through Amazon Bedrock and Google Cloud Vertex AI. On either platform, Anthropic says, usage is typically pay-per-token at standard Bedrock or Vertex AI pricing, and the cloud provider does the billing. For pricing and commitment requirements, she should contact the agency's AWS or Google Cloud account team. Published rates appear on the pages "Amazon Bedrock pricing" and "Cost of building and deploying AI models in Vertex AI." To get started with the service itself, Anthropic advises working with both the Anthropic account team and the AWS or Google Cloud account team.